**Deleting a skill with the `api-key` header**

With a Foundry resource name and a Foundry API key, a skill can be removed like this:

```bash
curl https://$ANTHROPIC_FOUNDRY_RESOURCE.services.ai.azure.com/anthropic/v1/skills/$SKILL_ID -X DELETE \
    -H 'anthropic-version: 2026-10-21' \
    -H "api-key: $ANTHROPIC_FOUNDRY_API_KEY"
```

The resource name is the first part of the host, the path starts with `/anthropic`, and the key goes in `api-key` rather than in the `Authorization: Bearer` header that the `api.anthropic.com` example uses. This is how the beta Delete Skill endpoint is called on Microsoft Foundry.